**Editing notes on a README paragraph about Claude citations**

A maintainer of a document question-answering library received this draft paragraph about citations, the Claude Platform feature that returns the passages supporting each claim in a response.

> *Draft:* "Citations work best on the Claude API, with partial support on some clouds. They are ZDR and HIPAA eligible."

**Note 1: "work best" ranks platforms that share one status.** On the first-party Claude API, citations are Available in the Messages API for all models. Six other platforms have that same entry, so the Claude API is one of seven equals in listed support.

**Note 2: "partial support on some clouds" is wrong and vague.** Name them. AWS users can reach citations through Amazon Bedrock, Amazon Bedrock (bedrock-runtime) or Claude Platform on AWS. Google Cloud users have Claude Models on Google Cloud, either Anthropic managed or Google managed. Microsoft Foundry is supported too. All of these use the Messages API.

**Note 3: the last sentence omits a condition.** Spell out ZDR as zero data retention, and keep its qualifier: restrictions apply to Covered Models. The feature is also eligible for HIPAA readiness.

> *Revision:* "Citations are available through the Messages API for all Claude models on seven platforms: the Claude API, Amazon Bedrock, Amazon Bedrock (bedrock-runtime), Claude Platform on AWS, Claude Models on Google Cloud (Anthropic managed), Claude Models on Google Cloud (Google managed) and Microsoft Foundry. The feature is eligible for HIPAA readiness and for zero data retention, where restrictions apply to Covered Models."

The revision is longer, and a reader can now find their own platform by name and see the retention condition.